Before approving a new tool, an IT administrator at a logistics firm asks three things. Who maintains it? How does it sign people in? Could a junior rep use it to see accounts that are normally hidden from him?

The Claude marketplace listing for the official Pipedrive connector answers each question. According to the listing, the connector is built and maintained by Pipedrive itself. It signs users in with secure OAuth authentication. It gives Claude access to live data in the Pipedrive CRM, the company's customer and sales records, while respecting the user's existing Pipedrive permissions. For the junior rep, this means that the permissions he already has in Pipedrive continue to apply when he works through Claude. These points are Pipedrive's claims in the listing, which presents them as reasons to use the official connector.